At 10 p.m. a support lead posts in the team's Slack incident channel asking for an urgent fix. The engineers are offline, and the message sits unanswered. No metric alarm fired, so automated monitoring never saw it.

Claude Tag fits incidents that arrive this way. It is in public beta and currently available in Slack, and it makes Claude a member of workplace channels, such as incident channels, under its own identity. Each new incident gets a first responder, so the late message can be actioned immediately.

In the AI-native SDLC playbook, this belongs to Stage 6 (Maintain), where a channel message is one of the triggers that start Claude's work. The response itself becomes part of that loop and serves as memory for future incidents. Teams on Microsoft Teams should note that incidents can arrive there too, but Claude Tag's current availability is in Slack.